**Q: `retry-after` on a Claude API 429: seconds or milliseconds? And is it always there?**

Seconds. The `retry-after` response header tells you how many seconds to wait before trying again, so a value of 30 means half a minute.

It is not always present. When the 429 happens because your usage tier's monthly spend cap has been reached, the response has no `retry-after` header, and retrying fails until access resumes. Don't substitute a default delay and loop in that case, since every attempt will fail. On the Messages API you can confirm the cause from the error body, where `error.details.error_code` is `enforced_spend_limit_reached`.